The `/summarize` slash command belongs to the research-agent demo in Anthropic's GitHub repository anthropics/claude-agent-sdk-demos. Its definition lives in `research-agent/.claude/commands/summarize.md`, which opens with this frontmatter and instruction:

```
---
description: Summarize all current research findings
---

Read all research notes in files/research_notes/ and create an executive summary.
```

Running the command therefore has Claude go through every note in `files/research_notes/` and produce an executive summary from them.